**Comparison: poorly fitting legal AI and Legora's approach with Claude**

Anthropic's customer story on Legora, a company that builds AI-powered legal technology, describes two ways AI can fit legal work badly and sets Legora's use of Claude against them. The characterizations below are Anthropic's.

| | What the story says |
|---|---|
| General-purpose models | Law firms often find that they struggle with specialized legal terminology, overlook critical nuances in contracts and do not adapt when regulations change. |
| Rigid AI solutions | They force companies into predefined patterns. |
| The standard for effective legal AI | It understands context across hundreds of pages, catches details that determine case outcomes and maintains absolute accuracy. |
| Legora with Claude | Users can build custom workflows tailored to specific legal practices and client requirements. |

Flexibility carries particular weight in legal tech, the story argues, because every practice area and every jurisdiction has different requirements. Legora CEO Max Junestrand linked this to the pace of product work: "Claude gives us the flexibility to build more diverse solutions faster."

Legora's product reflects that variety. One of its three Claude integrations consists of agentic workflows that adapt to different practice areas and case types. The other two are tabular review, for analyzing structured legal data, and assistant tools, which help lawyers locate relevant information quickly and draft documents.

Speed also matters on the engineering side. Separately from the Claude features in its platform, Legora uses Claude Code to accelerate its own software development.